**The `cancel` method on the Rust batches handle**

`cancel` is an async method on the handle returned by `client.messages().batches()` in the Anthropic Rust SDK. Given a reference to a batch's ID, it cancels that batch in Claude's Message Batches API. The ID is the `id` field of the batch that `batches.create` returned, the same value passed to `retrieve` and `results`.

```rust
let batches = client.messages().batches();
batches.cancel(&batch.id).await?;
```